Adding an agent with a new capability to a multi-agent system doesn't have to mean reworking the connections already in place. If agents communicate only by publishing events and subscribing to topics, a newcomer subscribes to what concerns it and a router starts passing it the matching messages. Publish and subscribe are the two primitives of the design that Anthropic's April 2026 post on multi-agent coordination patterns calls the message bus.